**Mixing slow custom tools with other tool features**

An agent on the Claude Messages API might answer its slow custom tools with running results and also use the MCP connector, programmatic tool calling or a server tool. Copying the sample program isn't sufficient for that combination. Requests that include server tools have additional cases, and the developer must add them when any of these features is present. They were left out, for the sake of length, of the sample Python loop and of the programs in the docs tutorial "Build an async tool loop".